**The `401` error in lazy authentication**

A `401` error is how an MCP server that uses lazy authentication refuses a request when Claude calls a tool that needs sign-in without an access token, the temporary secret identifying one person. Lazy authentication is an OAuth-only setup that asks for sign-in only when a tool needs it. After the refusal, the Claude app shows a **Connect** button in the chat and the user signs in. Claude then calls the tool again, this time with an access token.